**Q: I have a short break between meetings. How long is the roots walkthrough in the advanced MCP course, and how far into the course is it?**

Claude Academy lists "Roots walkthrough" at 15 minutes. It is lesson 6 of 11 in the course "Model Context Protocol: Advanced Topics", which puts it at the midpoint, with five lessons before it and five after it. The previous lesson is "Roots", and the next one is "JSON message types". "Roots walkthrough" is also the last lesson in the "Core MCP features" section, so finishing it brings you to the start of "Transports and communication".